Pine Labs Payments Assistant, a Claude marketplace plugin for querying a Pine Labs merchant account in plain language, has nine tools that deal with payments data. They are `get_order_details`, `search_transaction`, `get_settlement`, `get_payment_link`, `get_plans`, `get_subscriptions`, `get_presentation`, `get_merchant_success_rate` and `get_bin_details`. The plugin's listing describes its payments, settlement, subscription and reporting tools as read-only.